**New Session shortcut (Claude Code VS Code extension)**

New Session starts a new conversation in the Claude Code VS Code extension. Its shortcut is `Cmd+N` on Mac and `Ctrl+N` on Windows and Linux. Two conditions apply: Claude must be focused, and the `enableNewConversationShortcut` setting must be `true`. To reach the extension's settings, press `Cmd+,` (Mac) or `Ctrl+,` (Windows/Linux) and search for "Claude Code".